Clarify Agents can be built and configured from Claude through the Clarify plugin, a CRM (customer relationship management) integration in the Claude marketplace. The plugin's listing says the aim is to "automate your entire GTM motion," where GTM stands for go-to-market. Its agent tools are `create-or-update-agent`, `delete-agent` and `get-agents`.